**`claude daemon status`**

`claude daemon status` inspects the state of Claude Code background sessions without anyone having to read the state files directly.

```bash
claude daemon status
```

It reports whether the supervisor is reachable, the supervisor's process ID and version, the socket directory, and how many background sessions are live. The supervisor is the background service that runs the sessions shown in agent view, a feature in research preview.